**Delete External Key and `ExternalKeyDeleteResponse`**

Delete External Key is the Claude API operation, in the beta organization endpoints, that deletes an external key config by its ID:

```
DELETE /v1/organizations/external_keys/{external_key_id}
```

Its response is an `ExternalKeyDeleteResponse` object. The `type` field is `"external_key_deleted"`, which is also its default, and the `external_key_id` field is a string holding the ID of the deleted External Key.

```
type: "external_key_deleted"
external_key_id: string
```